**I wrote my `AccountBriefing` dataclass for the agent-sdk-workshop. Where do I plug it in so the agent uses it?**

Two files change. Each breakout, the workshop's term for one of its exercise agents, has a `config.py`, where you assign the schema to a new field. Then `_build_options()` in `agent_base.py` reads that field and passes it on to `ClaudeAgentOptions` in the Python Claude Agent SDK:

```python
# In config.py
OUTPUT_SCHEMA = AccountBriefing

# In agent_base.py, inside _build_options()
output_schema = getattr(config, "OUTPUT_SCHEMA", None)
if output_schema:
    options_kwargs["output_schema"] = output_schema
```

Because `getattr` falls back to `None`, a breakout without `OUTPUT_SCHEMA` skips the block. This pattern is conceptual: the exact SDK parameter name may vary by version, so confirm it against the current Python SDK reference before relying on `"output_schema"`.